A setup script, which a Claude Code cloud environment runs before Claude starts working, can write `~/.claude/CLAUDE.md` to add personal preferences you'd rather not commit to a shared repository. In an Anthropic-hosted environment, Claude Code loads that file as user instructions in the session. This script sets a commit-message preference:

```bash
#!/bin/bash
mkdir -p ~/.claude
cat > ~/.claude/CLAUDE.md <<'EOF'
Use conventional commit messages.
EOF
```

Put it on one of your own environments and not on a shared one.